**Instructions rather than an enforced boundary**

No enforced boundary keeps the agents from building, installing or running code, or from calling the network. They are only instructed to read the code and to avoid those actions. The work happens inside the user's own session and shares the trust model of a Claude Security scan, where the plugin adds no isolation of its own. Reads of any file are pre-approved by the skill, while writes and commands get no pre-approval. These terms describe the attack surface analysis in the Claude Security plugin for Claude Code.